`reader.metadata` is where pypdf exposes a PDF's metadata, as shown in Anthropic's `pdf` skill (`skills/pdf/SKILL.md` in the anthropics/skills repository). Here `reader` is a `PdfReader` opened on the file. The example reads four attributes from the metadata object: `title`, `author`, `subject` and `creator`.

```python
from pypdf import PdfReader, PdfWriter

reader = PdfReader("document.pdf")
meta = reader.metadata
print(f"Title: {meta.title}")
print(f"Author: {meta.author}")
print(f"Subject: {meta.subject}")
print(f"Creator: {meta.creator}")
```